**Q: Got "Fast mode disabled · Out of usage credits" in my Claude Code terminal. Will fast mode come back by itself, and is my setting gone?**

That notification appears in an interactive Claude Code session when you run out of usage credits mid-session. Claude Code turns fast mode off at that point, and the rejected fast mode request is retried at standard speed and pricing, so you can keep working.

Unlike a fast mode rate limit, running out of credits has no cooldown that re-enables fast mode when it expires. To turn fast mode back on, run `/fast`. Your saved fast mode preference isn't changed by any of this.